When a vendor has no record in the ledger, the ap-processor skill in Anthropic's Small Business plugin tells Claude to propose creating one with the bill's remit-to details (where payment is sent) and to ask the owner. Before the record is created, bank or remit-to details on a first bill are confirmed by phone, on a number the owner sources themselves rather than one taken from the bill. The skill notes that a vendor created by mistake becomes a cleanup job for the bookkeeper later.